**`SDKFilesPersistedEvent` (Claude Agent SDK, TypeScript)**

`SDKFilesPersistedEvent` is a system message that the TypeScript Agent SDK emits when file checkpoints are persisted to disk. Identify it by `type: "system"` together with `subtype: "files_persisted"`. The `files` array holds entries with a `filename` and a `file_id`, the `failed` array holds entries with a `filename` and an `error`, and `processed_at` is a string.

```typescript
type SDKFilesPersistedEvent = {
  type: "system";
  subtype: "files_persisted";
  files: { filename: string; file_id: string }[];
  failed: { filename: string; error: string }[];
  processed_at: string;
  uuid: UUID;
  session_id: string;
};
```